**Calling Get Plugin Usage with curl**

Get Plugin Usage, the Claude API's beta endpoint at `GET /v1/organizations/analytics/plugins`, returns an organization's plugin installs and invocations across Claude Code, Cowork, and Chat and Cowork unified (Cowork's features inside claude.ai chat). A basic call sends the version header and a bearer token, and the key in `$ANTHROPIC_API_KEY` needs the `read:analytics` scope:

```bash
curl https://api.anthropic.com/v1/organizations/analytics/plugins \
    -H 'anthropic-version: 2026-10-21' \
    -H "Authorization: Bearer $ANTHROPIC_API_KEY"
```